**Pointing existing runners at the Agent Proxy**

The self-hosted Agent Proxy for Claude Code (public beta) should take on existing self-hosted runners only when you switch those runners to the runner egress rule, which limits what a runner can reach. Before that switch, prepare a runner image that trusts the proxy's certificate authorities (CAs), along with the settings that runners require behind the proxy. Review the paths around the proxy that sessions keep, and the git and GitHub limits. Before sessions send traffic, review what Anthropic receives and how to limit it.